A running async call on the Claude Messages API outlasts both a wait and the end of Claude's turn. An async call is one whose first `tool_result` has `status: "running"`. A supported model such as Claude Opus 5 might call the wait tool, which the application declares and answers, or might end its turn to reply to the user. In both cases the slow call keeps running until the application sends its outcome in a later message. Async tools are limited to select models.